# Worked example: a Gusto payroll cross-check in month-end-prep

This example follows Step 5a of month-end-prep, the reconciliation skill in Anthropic's Small Business plugin (GitHub repository anthropics/knowledge-work-plugins). The business has Gusto connected and is closing March. All amounts are illustrative.

Claude first calls `list_payrolls` with `include=totals` and keeps the payrolls whose `check_date` is in March. Two runs qualify. From each `totals` it reads `gross_pay`, `employer_taxes`, `employee_taxes` and `net_pay`. It then calls `list_contractor_payments` for the same dates with `group_by_date=true` and takes `total.wages` and `total.reimbursements`.

The skill expects net pay, employer taxes and contractor wages together to appear as the month's payroll expense lines:

| Item | USD |
|---|---|
| Net pay, two runs | 9,000 |
| Employer taxes | 900 |
| Contractor wages | 1,500 |
| Expected total | 11,400 |
| Ledger payroll expense | 6,450 |
| Difference | 4,950 |

Any difference above 0.50 is a reconciliation item. The usual causes are a run posted to the wrong month or a payroll journal that has not yet been posted.

The close packet, meaning the exported spreadsheet and PDF, will show these totals and the count of two runs, with a footnote that contractor totals cover US contractors only. It will show no employee name, rate or per-person amount. The skill's rule is "Totals only, never people," and that detail belongs in the `payroll-prep` skill.

The difference then appears on the payroll line of the Step 6 summary, beside the counts for needs-attention items, settlement discrepancies, suspicious duplicates and missing receipts. Claude asks, "Ready to write the P&L summary and export the close packet?" and does not begin Steps 7–8 without explicit confirmation.